`workspace_id`, in the Anthropic Terraform provider (beta) on the Claude API, usually works as a check and not as a selector. It is optional. The credential decides the workspace, and the provider stops when `workspace_id` names a different one. Provider 0.2.0 and later make a single exception: an API key that isn't scoped to a workspace acts in the workspace that `workspace_id` names. An Admin API key does not qualify for that exception.